Ramp's integration of Claude Code with its observability stack, such as Datadog and Sentry, through Model Context Protocol (MCP) servers could reduce initial incident triage time by up to 80%. Anthropic's customer story on the financial operations company based this estimate on early observations. The reason it gave was that on-call engineers can quickly understand complex system issues without manually piecing together data from multiple sources.